**Q: Surely a JSON schema has to be written in JSON, even when I call Claude through `ant`?**

The `ant` CLI lets you write it in YAML. `ant messages create` reads the whole request from a heredoc, and the schema for structured outputs (which make Claude's response follow that schema) goes under `output_config`, then `format`, then `schema`, with `type: json_schema` set alongside it under `format`:

```bash
ant messages create <<'YAML'
model: claude-opus-5-6
max_tokens: 1024
messages:
  - role: user
    content: Extract the contact from "Ana Ruiz, ana@example.com".
output_config:
  format:
    type: json_schema
    schema:
      type: object
      properties:
        name: {type: string}
        email: {type: string}
      required: [name, email]
      additionalProperties: false
YAML
```

The schema rules are unchanged by the syntax: every object still needs `additionalProperties: false`. The JSON comes back in the response's text content block.